**The `advanced-tool-use-2025-11-20` beta header**

`anthropic-beta: advanced-tool-use-2025-11-20` is the beta header that the Claude Cookbook recipe "Tool search with embeddings" (November 24, 2025) sends on every request in its conversation loop. A code comment in the recipe labels it important because it enables tool definitions in tool results. With the Anthropic Python SDK, it goes to `messages.create` through the `extra_headers` argument:

```python
response = claude_client.messages.create(
    model="claude-sonnet-5-5",
    max_tokens=1024,
    tools=TOOL_LIBRARY + [TOOL_SEARCH_DEFINITION],
    messages=messages,
    extra_headers={"anthropic-beta": "advanced-tool-use-2025-11-20"},
)
```

Here `TOOL_LIBRARY` is the application's list of tools and `TOOL_SEARCH_DEFINITION` defines the search tool.